# How to audit beta headers before a Claude API release

Several Claude Platform features are tied to beta headers, which are sent with a request to use a beta capability. These steps show what to verify for four features when you prepare a release or move to another model.

**Step 1: thinking display.** List the thinking display options that your application uses. They have their own beta headers, so record the header that matches each one. Test streaming as well, since streaming behavior is part of how the options are defined. If your interface shows progress updates, confirm that your model is among those that write them.

**Step 2: per-message effort.** The request has two pieces, a system message and a beta header, and you should find both. Then check the placement of the message against the rules on where it must go. Confirm your assumptions about when the new effort begins and how long it lasts, handle the feature's errors, and review its restrictions. Support is defined by platform as well as by model.

**Step 3: task budgets.** A task budget is a budget visible to the model, which paces its work to it. Verify that the beta header is present and that the model is a supported one.

**Step 4: cache diagnostics.** This is the feature to reach for when you need the reason a request missed the prompt cache. Look up whether it currently needs a beta header so that it is ready when you have a miss to explain.

Record the results in a table with one row per feature and columns for header, model support and platform support.